**`--use-anthropic-gh true` on a self-hosted runner**

`--use-anthropic-gh true` turns on the built-in `gh api` of the Claude Code self-hosted runner. The option matters where settings guard Claude's GitHub tools by name, because Claude Code 2.1.328 (November 19, 2026) changed the built-in `gh api` to be off by default under that condition.

```
--use-anthropic-gh true
```